SEP-2085, a Model Context Protocol governance proposal created on 2025-12-05, requires a minimum comment period of five days before Core Maintainers vote on a governance amendment. Its stated reasoning is that five days allows for at least one meeting cycle while enabling timely decisions, in a project whose Core Maintainers meet on a regular bi-weekly schedule. The figure is a floor, not a fixed length. SEP-2085 is in Final status and reflects the design as accepted rather than any later changes.